Claude Managed Agents support in the Anthropic Go SDK expanded over three releases in May and June 2026. Version 1.41.0 (2026-05-06) added multiagents, outcomes, webhooks and vault validation. Version 1.44.0 (2026-05-19) added self-hosted sandboxes along with sandbox helpers in the client. Version 1.50.0 (2026-06-09) added deployments and environment variable credentials.